Existing integrations built on a beta version of Anthropic's computer use tool could keep using it when the tool reached general availability, because Anthropic kept the earlier beta versions available for them. Moving forward carries a caveat that Anthropic stated in its claude.com changelog: both the shape of the request and the handling of tools change on upgrading to the new toolset, `computer_toolset_20260801`.